The journal accepted Dr. Petrova's crop genetics paper and now wants a single image summarizing it. She has the findings written out but no idea which visual to begin from.

This is a job for Claude with the BioRender connector, which searches BioRender's scientific template library. For journal figures and graphical abstracts, she can give Claude the text of her paper's key findings and get template and icon suggestions for publication visuals. A request can also describe the figure directly:

```
I need to create a graphical abstract about CRISPR-Cas9 gene editing in plant cells. I want to show the Cas9 protein, guide RNA, DNA double-strand break, and the DNA repair process. Can you find me templates for CRISPR mechanisms and plant cell structures?
```

She must first connect BioRender to Claude and authenticate with an active BioRender account. Drafting a figure afterward counts toward her BioRender AI usage.